`/privacy-legal:matter-workspace close <slug>` archives a matter in the privacy-legal plugin of Anthropic's claude-for-legal repository. The slug is the lowercase, hyphenated name of the matter's folder. The subcommand confirms that `matters/<slug>/` exists, appends a "Closed" entry with today's date to `matters/<slug>/history.md`, and then moves the folder:

```
matters/<slug>/ → matters/_archived/<slug>/
```

If the matter being closed was the active matter, the subcommand also sets the `Active matter:` line to `none — practice-level context only`.